**Worked example: mapping a team's tools to the Engineering plugin's placeholders**

Suppose an engineering team talks in Microsoft Teams, keeps its code in Bitbucket, watches its services in Datadog and handles on-call incidents in Opsgenie. The team installs the Engineering plugin from Anthropic's knowledge-work-plugins repository:

```bash
claude plugin marketplace add anthropics/knowledge-work-plugins
claude plugin install engineering@knowledge-work-plugins
```

The plugin's files name tools through `~~category` placeholders, each of which stands for whatever tool the user connects in that category. For instance, `~~source control` might mean GitHub, GitLab or any other version control system with an MCP server. The team's job is to work out which of its tools fills each placeholder.

1. **`~~chat`.** Slack is the MCP server that the plugin includes for chat. Microsoft Teams is listed as the other option, so the team connects a server for Teams.
2. **`~~source control`.** GitHub is the included server here, with GitLab and Bitbucket as other options. Bitbucket fills the placeholder once the team connects it.
3. **`~~monitoring`.** Datadog is the included server, so this tool is already among the ones that come with the plugin. Had the team used New Relic, Grafana or Splunk, it would have been choosing one of the listed alternatives.
4. **`~~incident management`.** PagerDuty is the included server. Opsgenie is one of three other options, alongside Incident.io and FireHydrant, and the team connects it.

Of the team's four tools, one (Datadog) matches an included server and three (Microsoft Teams, Bitbucket and Opsgenie) appear among the plugin's other options.